# Reviewing a draft summary of Anthropic's data terms

The four statements below come from a draft internal summary about Claude Platform and Claude Code on Enterprise plans. Each needs a correction.

**Draft: "With zero data retention (ZDR), the model we pick makes no difference to retention."**
This overlooks Covered Models. For models in that category, Anthropic requires limited data retention and review as part of its safety work. The requirement comes on top of the other exceptions to ZDR, such as storage needed to comply with law or to combat misuse or harm.

**Draft: "Any Anthropic customer can sign the Business Associate Agreement (BAA)."**
Availability is narrower than that. Only customers who use Anthropic's HIPAA-eligible services, including those that qualify for zero data retention, can obtain the BAA.

**Draft: "Once the BAA is in place, it applies to every feature."**
The BAA brings conditions with it. Customers of Anthropic's HIPAA-eligible services must follow certain configuration requirements, and there are limitations on the features and integrations available to them. Use of the web search functionality, for example, is something that the BAA would not apply to. The summary should state that limitation and should not present it as the only one.

**Draft: "We can't ask about ZDR until we are paying customers."**
Prospective customers may ask too. Anyone who is a current or prospective customer of Claude Platform, or of Claude Code on an Enterprise plan, should take ZDR questions to Anthropic's Sales Team. The corrected summary should name that team as the contact.